**Reviewing a pull request that uses both `any` and `tool` for Claude's `tool_choice`. What separates them, and what could break?**

Each one forces a tool call in the Messages API, so a plain reply is off the table. The difference is who chooses. Suppose the request defines `get_order_info`, `send_email` and `create_invoice`. With `{"type": "any"}`, Claude selects one of the three. With `{"type": "tool", "name": "send_email"}`, only `send_email` is permitted.

Check the model next. Both types return a 400 error, whatever the thinking settings, on Claude Fable 5.2, Fable 5.1, Mythos 5.2, Mythos 5.1, Opus 5.6, Opus 5.5, Sonnet 5.6 and Sonnet 5.5. Other models, such as Claude Opus 5, accept them with adaptive thinking but return an error with manual extended thinking (`thinking: {type: "enabled"}`).